**Why removing MCP sessions came without a declared handle mechanism**

Keeping the change as small as possible explains why the removal of sessions from the Model Context Protocol (MCP) did not also bring a formal way to label state handles. Servers can return an ID like `basket_id` and accept it in later tool calls without any new protocol construct. A declaration mechanism was therefore placed out of scope and listed as future work. The proposal that drew this boundary is SEP-2567, created on 2026-03-11.